`request_uri` has a single use in signing in with Claude (beta): it is sent only after a pushed authorization request (PAR), carrying the value that the PAR endpoint returned, and it goes in the authorization URL. It is not a way to point `auth.claude.com` at an authorization request hosted on the developer's own URL, because the server doesn't fetch those. That is the reason the discovery document shows:

```
request_uri_parameter_supported  false
```